**How long does the file migration take once I change storage settings?**

*I assumed our self-hosted Claude Managed Agents server copies everything across in the background after I name a new bucket.*

There's no migration to wait for. With the Files API, in preview on self-hosted Claude Managed Agents, each file stays in the first store that held it. A store is the bucket, or the directory for servers on one host, that holds file contents. Naming a new one leaves existing files where they are, so keep the earlier store.

What happens to those files depends on the store's type. The server can still read an earlier bucket that it has access to. Files in an earlier directory return a `500` error until you change back. A database backup won't replace the store either, because it doesn't include file contents.